An operations lead at a game studio knows that a designer's temporary bump in Claude spending room will be undone, and asks what cap the designer will have afterward.

The bump is an automatic raise in the Claude API's beta Spend Limits API: a raise on a per-user limit, set when a member's increase request was approved automatically, which Anthropic later reverts unless the limit is set to a different amount first. The type `BetaSpendLimitAutoRaiseRevertsTo` says what that revert does, and it takes one of two forms:

- `BetaSpendLimitAutoRaiseRevertsToAmount` restores the member's earlier per-user amount.
- `BetaSpendLimitAutoRaiseRevertsToInherited` removes this limit, so that an inherited one applies again.

The lead checks which form applies to the designer's raise. With the first, the designer keeps a per-user limit at the earlier amount. With the second, the per-user limit goes away and the inherited limit governs the designer's spending.